A wedding planner's assistant scripts a proposal deck with widely spaced capitals in the headings, soft-cornered boxes and a background that fades from one color to another. The spacing and corners show no change, and he can't find a setting for the fade.

The `pptx` skill in Anthropic's anthropics/skills repository lists these three limits of the `pptxgenjs` library. The option `letterSpacing` is silently ignored, and the real option for spacing between characters is `charSpacing`. The corner option `rectRadius` works only on the `ROUNDED_RECTANGLE` shape and not on `RECTANGLE`, so the boxes need the rounded shape type. Gradient fills aren't supported at all. The skill's workaround for the fade is to use a gradient image as the slide background.